The setup cards are what `claude.ai/oncall` opens on when configuring Claude Tag on-call, the Team and Enterprise feature for incident response in Slack. They cover what Claude needs for incident work, such as connecting monitoring and alerting tools, granting repositories, and picking the Slack channels Claude works in. Only one step is required: adding a Slack channel or a channel-name prefix, like `incident-`. After that step, clicking the **Done** button at the top of the page leaves setup.